Nadia, a site reliability engineer, learned that her end-of-session snapshot script runs in its own process group, so she left her pods' shutdown allowance at the Kubernetes default of 30 seconds. Snapshots now come out truncated after restarts.

The script is a `post-session` hook on a Claude Code self-hosted runner (public beta on Team and Enterprise plans). Its separate process group shields it from group-wide signals, but not from cgroup-wide kills. Those include systemd's default `KillMode=control-group` and the `SIGKILL` that Kubernetes sends to the whole container when `terminationGracePeriodSeconds` expires. They reach everything, including a running hook.

The grace period therefore has to cover the whole drain, which is the runner's graceful shutdown and ends with the hook. Nadia reads the startup log line, `This runner needs up to 80s` at default settings, and sets `terminationGracePeriodSeconds` to at least that number.